A PDF's title, author, subject and creator can be printed in Python by opening the file and reading four attributes from one object:

```python
from pypdf import PdfReader, PdfWriter

reader = PdfReader("document.pdf")
meta = reader.metadata
print(f"Author: {meta.author}")
print(f"Title: {meta.title}")
print(f"Creator: {meta.creator}")
print(f"Subject: {meta.subject}")
```

The variable `meta` holds the object that carries those values, and it comes from the `metadata` attribute of pypdf's `PdfReader`. Anthropic's `pdf` skill for Claude, in the anthropics/skills GitHub repository, demonstrates `reader.metadata` among its basic pypdf operations.